`installed_plugins.set-aside.<date>.<hash>.json` files are copies that Claude Code makes of plugin install records no version can use, because their keys aren't valid plugin ids. They need no action, and the note about them ends with `Nothing needs doing about these copies.` Claude Code never reads the copies back, and they age out on the schedule of the `cleanupPeriodDays` setting. Until a copy is gone from beside `installed_plugins.json`, `claude plugin list` continues to print the note.